**Steering Claude from grep to rg with an explanation**

Tomás works in a huge monorepo where searches with `grep` crawl. He keeps interrupting Claude Code to say that the team uses `rg`, and he wants that correction delivered automatically.

A `PreToolUse` hook, a script that Claude Code runs before a tool call executes, can deny the call and tell Claude why. His script reads the Bash command from `tool_input.command` in the JSON on stdin. When it finds `grep`, it prints this object to stdout and exits 0:

```json
{
  "hookSpecificOutput": {
    "hookEventName": "PreToolUse",
    "permissionDecision": "deny",
    "permissionDecisionReason": "Use rg instead of grep for better performance"
  }
}
```

On `"deny"`, Claude Code cancels the tool call and feeds the `permissionDecisionReason` text back to Claude. Because this hook answers with JSON, it should exit 0 and not also use exit 2; each hook picks one of the two approaches.